A maker of classroom robotics kits wants Claude to search its build guides from a Java backend. The engineer has the search function ready and asks how to describe it to Claude and have it called automatically.

The Java SDK's tool runner (beta) fits, since it runs tools when Claude calls them. Describe the input as an annotated class, pair it with a lambda through `BetaRunnableTool.of`, and register it with `.addTool(...)`. The resulting `BetaToolRunner` iterates `BetaMessage` objects. The example uses Claude Opus 5.6 (`claude-opus-5-6`), and `findGuides` is the company's own function returning a string.

```java
@JsonClassDescription("Search documents for relevant information")
static class SearchDocuments {
    @JsonPropertyDescription("Search query")
    public String query;
}

BetaRunnableTool searchDocuments = BetaRunnableTool.of(SearchDocuments.class, input ->
    BetaToolResultBlockParam.Content.ofBlocks(List.of(
        BetaToolResultBlockParam.Content.Block.ofText(
            BetaTextBlockParam.builder().text(findGuides(input.query)).build()))));

void main() {
    AnthropicClient client = AnthropicOkHttpClient.fromEnv();

    BetaToolRunner runner = client.beta()
        .messages()
        .toolRunner(MessageCreateParams.builder()
            .model(Model.CLAUDE_OPUS_5_6)
            .maxTokens(1024)
            .addUserMessage("Search for the line-following robot guide")
            .addTool(searchDocuments)
            .build());

    for (BetaMessage message : runner) {
        IO.println(message);
    }
}
```